**`usage.active_seconds`: overlap counted once**

`usage.active_seconds` measures how long a Claude Managed Agents session had at least one thread running. A second during which several threads work concurrently adds one second to it. The similarly named `stats.active_seconds` works differently and sums the time of each thread separately. If three threads all run through the same 40 seconds and nothing else runs, `usage.active_seconds` reflects 40 seconds while `stats.active_seconds` reflects 120.